Percentages mean little to a team lead who thinks in dollars and wants "spent so far out of my monthly allowance" visible in the terminal. Behind a Claude apps gateway with spend limits, Claude Code passes this to his status line script in the JSON on stdin, inside `rate_limits.spend_limit`:

```json
"spend_limit": {
  "used_percentage": 62.8,
  "resets_at": 1740787200,
  "used_usd": 314.12,
  "limit_usd": 500,
  "period": "monthly"
}
```

`used_usd` is his estimated spend so far and `limit_usd` is his limit, both in US dollars. `period` names the span the limit covers: `daily`, `weekly`, or `monthly`. These three fields require v2.1.284 or later on both Claude Code and the gateway, and a script should treat them as optional. The gateway computes `used_usd` from token counts, so the figure is an estimate and not a billed amount.